A university's research computing office has just opened a new lab, and Tomasz, who handles the setup scripts, needs the lab's name to become one of the choices under an existing project tag. His script sometimes runs twice, so he wants to know what happens when the same name is sent again.

Add Project Tag Value, in the beta Claude API organization reference, is the call he needs. It adds a value to the list that belongs to a project tag key:

```
POST /v1/organizations/apps/project_tag_keys/{project_tag_key_id}/values
```

The `{project_tag_key_id}` segment of the path identifies which key's list receives the value. As for the repeated run, a value that is already on the list is returned unchanged, so the second request hands back the existing entry as it stands. That includes an archived value, which stays archived, so Tomasz's script should read `archived_at` in the response.